**Help, all my Claude conversations vanished from the add-in on my Windows PC. Do I need to restore something?**

Probably not yet. Before anything else, check which Office account is signed in. On Windows, Claude for M365 splits its data store by signed-in Office account, so history can look missing when Office is using a different account from the one you had before.

If that is what happened, sign back in to the original Office account. The chat history is restored, and there is nothing to copy or repair. If the account is the right one and the history disappeared after a Microsoft 365 update, that is a separate known case with its own troubleshooting guidance.